Teachers using a tutoring app submit their course notes, and an agent is supposed to turn each set into practice exercises. The developer needs a way to hand the document over as a real file, since copying its text into a message is clumsy for long notes. The Files API on Claude Platform fits, because it uploads files for use as Managed Agents session resources.

Over HTTP, an upload is a `POST` to `/v1/files`. The TypeScript SDK call is in the beta namespace and takes an object with a `file` field:

```ts
const uploaded = await client.beta.files.upload({ file });
```

In this snippet `file` holds a teacher's notes. Once uploaded, the notes are among the files on the account, and listing with `GET /v1/files` and no `scope_id` filter returns all files uploaded there. Later operations such as metadata lookup and deletion address a file by ID under `/v1/files/{id}`.